**Making sure a Claude Code review covers the entire branch**

If you need every commit on a branch checked for bugs, name a range explicitly:

```text
/code-review main...my-feature
```

Leaving the target off normally selects uncommitted changes to tracked files plus the commits ahead of `origin`'s default branch. That selection of commits can shift, though, when the branch is stacked with Graphite or git-town, when Claude Opus 5 runs at `medium` or `high` effort, or when a fork has an `upstream` remote. An explicit target on Claude Code's `/code-review` command is the way to get the full branch.